Staying clear of long context prices on Claude Haiku 5.5 means that no prompt goes over 100,000 tokens, even in a conversation that keeps growing. In 45-request Messages API sessions measured by Anthropic on October 21, 2026, each user turn carried 10,000 filler tokens. Sessions summarized at the 150,000-token default cost $0.272 USD. Sessions summarized at 90,000 tokens peaked at a 97,269-token prompt and cost $0.082 USD. The setting that differed was the trigger of compaction at a token threshold, which has to sit far enough under 100,000 to leave room for overshoot.